**Only our platform team holds `roles/claude.admin`. Must I approve the Claude Console app for the whole company, or can I narrow it? We use Claude Models on Google Cloud (Anthropic managed).**

You can narrow it. While you allow the Claude Console app in the Google Admin console, the **Scope** choice sets who is covered, by organizational unit. To cover the people with `roles/claude.admin`, click **Select org units**, click **Include organizations**, select the checkbox for each organizational unit they're in, and click **Select**. To cover everyone instead, leave the top organizational unit selected. Click **Continue** in either case. Of the three predefined IAM roles, only `roles/claude.admin` lets a person open the Claude Console.